**Decision Guide: Rolling Out the Claude Desktop App in an Organization**

The Claude desktop app supports standard enterprise deployment. An IT team planning a rollout can work through these questions.

**Which operating systems are in use?** For Windows, enterprise deployment uses MSIX installers. For Mac, it uses PKG installers. If some staff run Linux, Claude Desktop for Linux exists as a beta that supports Ubuntu and Debian on x64 and arm64. Other distributions are planned for the future.

**Who decides when a new version arrives?** The organization can control version updates, testing and approving them on its own timeline.

**How do people sign in?** Managed devices get automatic SSO (single sign-on) authentication.

**Which desktop extensions should the team have?** Desktop extensions are locally installed additions supported by the desktop app. They give Claude access to local file systems, browsers, and native applications. An organization can pre-approve which of them its team can access.

**Is a particular plan needed to use the apps?** The Claude desktop and mobile apps are available to all plan types, namely Free, Pro, Max, Ultra, Team, and Enterprise. Some features are only available to paid plans, so a team should confirm that its plan includes the features it intends to use.